**Typing dots that never resolve**

A pet-food brand's internal chat shows typing dots as soon as its agent's background ingredient audit finishes, expecting an immediate reply. Sometimes the dots hang for minutes, and sometimes forever.

The audit is a workflow run in Claude Managed Agents (beta): one execution of a program the agent wrote to run many agents. After `workflow_run.status_ended`, the agent gets a turn to read how the run ended, but the timing varies. At the session's budget, or while the primary thread waits on your client, the turn comes later. With async tools, the agent can read how a run ended while a call waits on your client.

After an interrupt, the turn might not come. The chat then has two options: send a `user.message`, or read `result` from `workflow_run.status_ended` and display the outcome directly.